**Who Names the Task? Client-Generated IDs in MCP's SEP-1686**

SEP-1686, titled Tasks, is a Model Context Protocol (MCP) proposal created on 2025-10-20. It has Final status and is kept as a historical record of the experimental tasks feature that shipped in the `2025-11-25` specification, so later protocol changes are not reflected in it. A task, in this proposal, augments an ordinary request such as a tool call so that the caller can start work now and fetch the result later, using a task ID to query state and results.

The proposal assigned the job of creating that ID to the client rather than the server. Its main argument was idempotent task creation, meaning that sending the same request twice does not start the work twice. When a request times out, or the connection drops before the response arrives, the client can send the task-augmented request again with the ID it already chose. The server checks task IDs for uniqueness and answers a duplicate with an error, and that error tells the client that the first attempt did create the task.

Server-assigned IDs fail in this situation. After a timeout or a connection failure, the client cannot tell whether the task exists, and any retry risks launching a second copy of the same work.

A second argument concerned the client's own code. A client that invented the ID never has to correlate the initial response with a task identifier or parse a server-assigned value out of that response before it can poll. Asynchronous programs benefit most, because they often want to store the task ID before any response has come back.